**Not reporting a guess as the cause**

Stating an unconfirmed leading cause as the reason a machine stopped means claiming something nobody has checked. The claude-for-manufacturing plugin guards against that in Chain 4 (breakdown to next report), where the chain waits on a person working on the physical machine and the diagnosis remains advisory the whole way. Every downtime record passed from `breakdown-diagnosis` to `daily-production-report` therefore declares its standing as `advisory`, `technician_confirmed` or `superseded`, in the required field `diagnosis_state`.